**Briefing: the E2e plugin in the Claude plugin marketplace**

E2e is a plugin for writing, running and debugging tests. Its listing in the Claude plugin marketplace, at claude.com/marketplace/plugins/e2e, offers an "Add to Claude" link and describes what the plugin installs, what it asks about and what it contains.

**Installation.** The plugin installs a specific version of the e2e testing tool, `e2e@0.26.1`, and the place it goes is Claude's plugin cache. The plugin also starts that tool's MCP (Model Context Protocol) server.

**Actions that come with a question first.** According to the listing, E2e asks before it does any of the following:

- saving a telemetry ID
- installing other tools
- writing config, skills, tests or reports

The last line covers four kinds of written output, so a report is treated the same way as a test or a piece of config.

**Contents.** Under "What's included", the listing names three entries. The first shares the plugin's name, E2e, and is labeled "Runs on your computer", meaning the user's own machine. The other two are `create-verification-skill` and `e2e`. Capitalization matters when reading these names: E2e with a capital letter is both the plugin and its locally running component, while lowercase `e2e` names a separate included item as well as the tool that gets installed.